A chess-coaching app on Claude Sonnet 4.6 showed players a digest of the model's reasoning without any special setting. Its developer migrated the Messages API calls to Claude Sonnet 5.6, and the digest went empty.

The default changed. On Claude Sonnet 4.6, Sonnet 4.5, Sonnet 4 and Haiku 4.5, the thinking configuration's `display` defaults to `"summarized"`. Claude Sonnet 5.6 returns `thinking` blocks with a signature and no text unless asked, so code coming from those four models must request summaries explicitly. In the Python SDK:

```python
client.messages.create(
    model="claude-sonnet-5-6",
    max_tokens=16000,
    thinking={"type": "adaptive", "display": "summarized"},
    output_config={"effort": "medium"},
    messages=[{"role": "user", "content": "..."}],
)
```

With `"summarized"`, Claude Sonnet 5.6 returns summaries of its reasoning along with progress updates, the notes it writes between tool calls. The app renders the non-empty `thinking` blocks and the `text` blocks in arrival order.